A `tool_result` block with `"status": "running"`, sent as the first result of a custom tool call, makes that call async on the Claude Messages API. Claude keeps working, and the application sends another `tool_result` block for the same call once the output is ready. The tool's definition stays unchanged. If the response that contained the slow call also contained other calls, their results travel in that same message, as they normally do. The request also needs the wait tool (`wait_20261101`) in `tools`. Claude Opus 4.8 and newer models support this with no beta header of its own, and batch processing doesn't support it.